**Q: What do I need before using the WeInc connector in Claude, and will it cost me anything? I'm also nervous about it publishing something half-finished.**

You need a WeInc account, which is free to create at my.we.inc. You sign in once. On cost, WeInc's listing in the Claude marketplace states that making and changing sites is free.

As for accidental publishing, the listing says that Claude asks before anything goes live. You therefore get a question from Claude before a site made with the WeInc connector is put on the internet.